Devon handles builds and packaging for a small events company. A developer hands him a Linux bot written against the Zoom Video SDK and asks him to prepare a machine that can run it, and Devon needs to know which supporting libraries to provide and where to get them. According to the Video SDK for Linux architecture guide in the partner-built Zoom plugin (anthropics/knowledge-work-plugins), the SDK requires Qt5 libraries, and those libraries come bundled in the SDK package itself.

The guide gives two steps. First, copy the Qt5 libraries from the SDK's `samples/qt_libs/Qt/lib/` directory. Second, create symlinks for the versioned libraries. Devon therefore takes the files from the SDK package he already has, adds the symlinks, and can turn to the Qt Dependencies Guide that the architecture guide points to for further detail.